Keeping a secret unreadable to agent-written code, while still letting the agent make authenticated requests, is the job of a vault in Claude Managed Agents (beta). Injection happens in Anthropic-side proxies after the outbound request exits the session's sandbox, so nothing inside can get at the value, prompt injection included. The protection fails only if the remote service sends the credential back, for example by repeating request headers in its reply, because nothing redacts responses on their way in. For that reason, restrict access to trusted hosts.